**Q: What does the cold-start interview in Anthropic's privacy-legal plugin actually do?**

It is the setup step for the plugin. The `cold-start-interview` skill belongs to the privacy-legal plugin in Anthropic's GitHub repository anthropics/claude-for-legal, and it interviews you to learn how your privacy practice works. From that interview it writes a practice profile in a file called CLAUDE.md. The profile draws on three of your own documents: your privacy policy, your data processing agreement (DPA) template, and a reference privacy impact assessment (PIA). The skill's own description says it "learns your privacy practice and writes CLAUDE.md from your policy, DPA template, and a reference PIA."